How does a Python developer show live output for a question that needs a web lookup, such as tomorrow's forecast for a trip? With the Anthropic Python SDK, the request to Claude Opus 5.6 on the Messages API lists the web search tool and runs through a streaming context manager. Each text chunk is printed with `end=""` and `flush=True` as it comes in. The method that does this is `client.messages.stream()`, read through `text_stream`.

```python
client = anthropic.Anthropic()

with client.messages.stream(
    model="claude-opus-5-6",
    max_tokens=1024,
    tools=[{"type": "web_search_20250305", "name": "web_search", "max_uses": 5}],
    messages=[{"role": "user", "content": "Will it rain in Boston tomorrow?"}],
) as stream:
    for text in stream.text_stream:
        print(text, end="", flush=True)
```